To get to **Settings > Code** while using Claude Code in a browser at claude.ai/code, type the `/config` command. A person who wants to alter how a cloud session behaves should use an environment variable on its environment, or, where the session reads the repository's shared `.claude/settings.json`, a key committed to that file.